**Two observations that show the secret stays outside the sandbox**

A correctly working egress gateway on self-hosted Claude Managed Agents produces two results at once: the sandbox can't see the real secret, yet an authenticated call succeeds. Both can be observed in a session created with the credential's vault. For a credential named `GITHUB_TOKEN` that lists `api.github.com`, ask the agent to run `curl -sS -H "Authorization: Bearer $GITHUB_TOKEN" https://api.github.com/user`, which returns the profile of the token's GitHub account. Running `printenv GITHUB_TOKEN` there shows only a placeholder, recognizable by its prefix, `cma_ph_`.